Dashboard downloads are the subject of three separate tools in one Claude plugin, named with the verbs start, check and fetch. The exact identifiers are `startDashboardDownload`, `checkDashboardDownload` and `fetchDashboardDownload`. All three appear in the tool list of Omni Analytics, a Claude marketplace plugin with which users can also build new dashboards and custom apps.